**Q: So I got a GREEN on an NDA, I'm not a lawyer, and I haven't talked to one yet. Does the commercial-legal plugin give me anything I can bring to that conversation?**

Yes. When a user whose Role is Non-lawyer has not reviewed a GREEN NDA with an attorney, the nda-review skill in Anthropic's commercial-legal plugin (claude-for-legal repository) has Claude generate a 1-page brief to bring to one. GREEN is the result that routes an NDA to signature.

The brief covers the counterparty, the NDA's direction (mutual or one-way), the playbook checks that were run, anything the playbook didn't cover, what could go wrong if the NDA is signed as-is, and the three things to ask the attorney.